# Welcome note for a new teammate working on our Claude API pharmacy-stock bot

Before you open the repository, here is the mental model our code is built on.

Think of tool use on the Claude API as a contract. We decide which operations exist and what their inputs and outputs look like, and Claude decides when and how to call them. Claude never runs an operation itself. It emits a structured request, something else does the work, and the result returns to the conversation. For that reason Claude acts less like a text generator in our system and more like a function we call.

What that "something else" is depends on where the tool's code runs, and there are three cases:

- **User-defined tools:** we write the schema and we run the code.
- **Anthropic-schema tools:** Anthropic publishes the schema, and we still run the code.
- **Server-executed tools:** we enable the tool in the request, and Anthropic runs the code.

Your first tickets all fall in the first group. `check_shelf_count` queries our database, `ask_supplier` makes an HTTP call, and `save_reorder_list` writes a file. Logic that belongs to one application reaches Claude through user-defined tools like these, which account for the vast majority of tool-use traffic. Claude receives the schema we provide and the result we return. The function body is never sent to it.

Claude cannot run our code, so our application has to drive the agentic loop, the repeated exchange of tool requests and results. Every call is one round trip: Claude asks, we execute and report back, and Claude carries on. An Anthropic-schema tool added later would need that same loop from us, because it is client-executed too.